**A limit that must hold versus a limit the model works within**

Some limits have to be applied by the platform, and others only need to guide the model. When new model requests must stop after one session's spend reaches a dollar figure such as $5 (entered as `"500"`, in cents), the matching feature is a Claude Managed Agents session budget, which is in beta. If a token allowance that the model self-regulates against during a single agentic loop is enough, that describes a Messages API task budget, which is advisory rather than enforced.